Hugo keeps two Claude Code sessions open on one laptop and has one pass test results to the other. Sometimes the results never showed up, although the sending side looked as if all had gone well.

Cross-session messaging became clearer about failures in Claude Code 2.1.238 (August 20, 2026). Sending to a session on the same machine that refuses inbound messages began reporting "refused" to the sender instead of a silent success. One way a session refuses is the setting `crossSessionInbound: "refuse"`.

The release covered a second case. When a session's inbox drops messages because of a rate limit or a full queue, it tells the sending session, where those messages used to vanish silently. On 2.1.238 or later, Hugo learns from the sending session about either outcome.